**Why the Python MCP chatbot allows 10000 tokens**

With `claude-haiku-5-5`, the `max_tokens` limit covers more than the visible answer. Adaptive thinking is what this model does unless instructed otherwise, and thinking plus the reply share the one cap. A limit for this model should be chosen with space for each. The Python client in the Model Context Protocol (MCP) tutorial "Build an MCP client", docs version 2026-07-28, selects that model through `ANTHROPIC_MODEL = "claude-haiku-5-5"` and handles the shared cap with `MAX_TOKENS = 10000`. Beside it sits a separate constant, `MAX_TOOL_TURNS = 10`.